**I moved to my own sandbox and my input files and repo aren't there. Wasn't that automatic before?**

It was handled for you before because you were in a cloud environment. In Claude Managed Agents (beta), Anthropic manages file mounting, GitHub repository mounting, and the sandbox lifecycle when it runs the sandbox. With a self-hosted sandbox, which runs on your own infrastructure, all three become yours to manage.

Concretely, the `file` and `github_repository` session resources are cloud environment features that you give up by self-hosting. You stage the input files yourself and mount your own GitHub repository. The lifecycle of the sandbox on your hosts is also in your hands, so plan for it alongside the mounting work.